**Q: I'm moving my Claude file uploads to Microsoft Foundry and planned to keep sending `Authorization: Bearer` with the Foundry key. Is that how the request is written?**

The Foundry version is written differently: the key goes in an `api-key` header in place of `Authorization: Bearer`. The URL also changes, with your resource name as the subdomain and `/anthropic` ahead of `/v1/files`. Here is the Upload File call (beta Files API) on Microsoft Foundry:

```bash
curl https://$ANTHROPIC_FOUNDRY_RESOURCE.services.ai.azure.com/anthropic/v1/files \
    -H 'Content-Type: multipart/form-data' \
    -H 'anthropic-version: 2026-10-21' \
    -H "api-key: $ANTHROPIC_FOUNDRY_API_KEY" \
    -F 'file=@/path/to/file'
```

Define `ANTHROPIC_FOUNDRY_RESOURCE` and `ANTHROPIC_FOUNDRY_API_KEY` first. The multipart content type, version header and `file` part match the direct Claude API request.